**Q: Can I send `statsPeriod` together with `start` and `end` in one Sentry request? I figured they'd combine.**

They don't combine. The sentry-api skill's reference in Anthropic's claude-tag-plugins repository states that the two time filters are mutually exclusive, so each request uses one or the other.

`statsPeriod` is a relative window, with values such as `1h`, `24h`, `14d` and `90d`. `start` and `end` mark a range with ISO-8601 values. Most endpoints default to 14 days. `statsPeriod` has a cap on its length, and `start`/`end` allows ranges longer than that cap, so use that pair when you need to reach further back.